**How to Read a Child Organization's Plugin Marketplace with Terraform**

The `anthropic_beta_plugin_marketplace` data source in the Anthropic Terraform provider (public beta, source address `anthropics/anthropic`) reads one plugin marketplace. With the right key, its optional `organization_id` argument redirects the read to a child organization.

1. **Check the key.** Reading a child requires a `read:org_audit` or `read:compliance_org_data` key that was created for all of a parent organization's linked organizations. Any other key may pass only its own organization's ID, and naming a different organization returns a 404.

2. **Supply the marketplace.** Set `marketplace_id`, the only required argument, to an ID prefixed `marketplace_`.

3. **Name the child.** Set `organization_id` to the child's UUID or its `org_`-prefixed ID. That child is then read instead of the organization in which the key was created. A value in neither format returns a 400.

4. **Add beta header values if needed.** The other optional argument, `betas`, takes a list of strings that go in the `anthropic-beta` header in addition to the provider's `betas`.

With placeholder IDs, the configuration looks like this:

```hcl
data "anthropic_beta_plugin_marketplace" "child" {
  marketplace_id  = "marketplace_..."
  organization_id = "org_..."
}
```

A well-formed ID can still fail. For a parent-wide key of the kind described in step 1, the response is a 404 when the named organization is not a child of the key's parent, and also when the Plugins API is not available in that organization.

For one kind of key the argument stops being optional: a key with no organization of its own must always pass `organization_id`.